**Q: Getting a 400 on the user profile calls in Linked billing. What does it check?**

It depends on which call you made. In Claude Platform OAuth Linked billing (beta), the status check, `GET /v1/user_profiles/{id}`, tells you whether a customer is still linked. It answers `400` in two cases: `oauth_app_id` doesn't have the form of a client ID, or you left out the beta header.

The unlink endpoint, `POST /v1/user_profiles/{id}/unlink`, ends your app's connections on a profile. Its `400` concerns `oauth_app_id` alone, which is either absent or not shaped like a client ID. A well-formed unlink body carries your app's client ID like this:

```json
{"oauth_app_id": "clid_01ABcDeFgHiJkLmNoPqRsTuV"}
```

Look at that value first on either call, and on the status check also confirm that the beta header went out.